The Zoom plugin's rivet-sdk skill lists three version signals for Rivet, the `@zoom/rivet` package. The first is the package version recorded in `package.json`. The second is the TypeDoc documentation under `zoom.github.io/rivet-javascript`, with its modules, classes and type aliases. The third is the changelog at https://developers.zoom.us/changelog/, where updates are posted. The skill ships in the partner-built Zoom plugin for Claude in anthropics/knowledge-work-plugins.